Grace runs knowledge management for a nonprofit and wants a weekly report of which text notes in a Claude project were edited most recently. Her developer finds a last-modified field in the response, but it is empty on every note.

Those notes are project documents, which the Claude Compliance API's List project attachments endpoint (`GET /v1/compliance/apps/projects/{project_id}/attachments`) returns as `ProjectDoc` objects. The `updated_at` field on a `ProjectDoc` is reserved for future use and is currently always null, so the report cannot be built on it. The other fields are `type` (`"project_doc"`), `id` (such as `claude_proj_doc_abcd`), `created_at`, `filename` (a display name such as `document.txt`) and `mime_type`, which is always `text/plain`. Grace's report can show when each document was created, using `created_at`.